An IT administrator at a university needs a job that runs every night to manage Zoom accounts and produce usage reports. She also wants her own server to be told when events happen in Zoom. These are two separate problems, and the `choose-zoom-approach` skill in the partner-built Zoom plugin for Claude, in Anthropic's knowledge-work-plugins repository, maps each one to its own primary Zoom surface, meaning the integration product the design is built on.

For deterministic backend automation, account management, reporting and scheduled jobs, the skill names the Zoom REST API (`rest-api`). The nightly account and reporting job belongs there. For event delivery to a backend, it names Webhooks (`webhooks`) or WebSockets (`websockets`), so either of those is the primary choice for getting events to her server.